A video-captioning startup is rolling back a bad upgrade of self-hosted Claude Managed Agents by restoring last night's database backup. This morning's sessions wrote subtitle drafts into `/workspace`, the directory where an agent keeps its working files. The operator disabled idle cleanup earlier and assumes those drafts will survive.

That assumption is wrong. Starting the sandboxes during a restore permanently deletes the `/workspace` files of every session created since the backup, and having idle cleanup off doesn't prevent it.

The drafts have to be copied out first. Save each affected session's files to its own `.tar` file before you start the sandboxes, and confirm with `tar -tf` that the archive lists what you expect. An agent wrote those files, so treat them as untrusted: unpack them in an empty directory and don't run `git` there.